Access to Claude Tag can be limited to members whose role permits it, limited to members with a linked Claude account, or left available to everyone in a connected workspace such as Slack. The Compliance API expresses those three choices as `require_permission`, `require_linked` and `open`, in that order. To see which one an organization enforces, request its effective settings with `GET /v1/compliance/organizations/{organization_id}/settings` and read the entry named `claude_in_slack_access_mode`.